**Since the run survives ordinary exceptions anyway, is wrapping my driver's actions in try/except just busywork?**

It decides what Claude reads. With the browser toolset (beta, Python and TypeScript SDKs), an exception that escapes a member, meaning an action method such as `navigate`, is passed to Claude with its own message: `ClassName: message` in Python, `Error: message` in TypeScript. The SDK doesn't hide local paths in that text, so whatever your automation library put there goes through. The recommended pattern is to catch the exception inside the member and raise `ToolError` (throw it in TypeScript) with wording you chose, such as "The page did not finish loading." Claude reads that sentence as an error result, and the run continues.